`office_agents` is the prefix of the `product_surface` values that the Claude Compliance API uses for Claude for Microsoft 365 sessions in Excel, PowerPoint, Word, and Outlook. On September 24, 2026, the Compliance API local session endpoints, which deal with sessions on users' machines, came out of beta for sessions of this kind.